**`user.message` and `user.define_outcome` as intent under `auto`**

`user.message` events and the description of a `user.define_outcome` event have special weight in Claude Managed Agents when a tool uses the `auto` permission policy, where the server evaluates each call. The server handles session content as material to assess and does not follow it as instructions, but text posted in these two places counts as your intent, even when it is end-user text you relayed. Such text can lead to allowing a call that would otherwise be denied. Some calls are evaluated as high-risk regardless.